**Why is `workspace_id` empty on some of my `platform_agent_created` events? I thought it was always filled in.**

It isn't guaranteed. On the Compliance API activities `platform_agent_created`, `platform_agent_archived` and `platform_agent_deleted`, returned by `GET /v1/compliance/activities`, `workspace_id` is an optional string that may also be null. When present, it is a tagged workspace ID in the form "wrkspc_01HX...". The field is optional because credentials scoped to the organization may not resolve a workspace at the time of the request. Code that groups agent activity by workspace should accept both a missing field and a null value. `agent_id`, by contrast, is a non-optional string on all three types, so it is available for identifying the agent.